A junior lawyer finishes reading the review of a marketing agency's agreement and faces the obvious question of what to do now. She could start drafting, take it to someone senior, gather more information or hold off.

The vendor-agreement-review skill in the commercial-legal plugin of Anthropic's claude-for-legal repository tells Claude to end each review with a next-steps decision tree, a short set of options for what happens next. The tree follows the `## Outputs` section of the plugin's CLAUDE.md file. It has five default branches: draft the X, escalate, get more facts, watch and wait, and something else.

Those five are "a starting point, not a lock-in". Claude is told to customize the options to what the skill just produced, so the branches should fit this particular review. The choice stays with her, since the skill states: "The tree is the output; the lawyer picks."